# Worked example: one tool round trip in MCP Sampling

This walkthrough follows a weather question through Sampling, the Model Context Protocol (MCP) feature in which a server requests a model completion through the client. Sampling is deprecated as of protocol version `2026-07-28`, so new implementations SHOULD NOT adopt it. Tool-enabled requests may only go to clients that declared the `sampling.tools` capability.

**Step 1: the model asks for a tool.** A sampling result has four fields: `role`, `content`, `model` (the name of the model that generated the message) and `stopReason` (why sampling stopped, if known). Here it returns a `tool_use` block, made of `id`, `name` and `input`:

```json
{
  "role": "assistant",
  "content": [
    { "type": "tool_use", "id": "call_abc123", "name": "get_weather", "input": { "city": "Paris" } }
  ],
  "model": "<model name>",
  "stopReason": "toolUse"
}
```

The value `"toolUse"` means the model wants one or more tools. The specification also defines `"endTurn"`, `"stopSequence"` and `"maxTokens"`, and implementations MAY supply other values.

**Step 2: the server answers.** A `tool_result` block points back to the call through `toolUseId` and wraps its output in a `content` array:

```json
{
  "role": "user",
  "content": {
    "type": "tool_result",
    "toolUseId": "call_abc123",
    "content": [{ "type": "text", "text": "Weather in Paris: 18°C, partly cloudy" }]
  }
}
```

Of the five block types (`text`, `image`, `audio`, `tool_use`, `tool_result`), only `tool_result` may appear at the top level of this message, because a user message holding tool results MUST hold nothing else.

**Step 3: the model replies.** A result with one text response can carry `content` as a single block instead of an array. A `stopReason` of `"endTurn"` signals that the participant is yielding the conversation to the other party.